# Which domain file should a topic go in? A decision guide for the data-context-extractor skill

The Domain Reference File Template belongs to the data-context-extractor skill of Anthropic's Data Analyst plugin. It sits at `data/skills/data-context-extractor/references/domain-template.md` in the anthropics/knowledge-work-plugins repository on GitHub, and it is the pattern for writing reference files about specific data domains, for example revenue, users or marketing. The template suggests creating a separate file for each common domain and names seven of them.

Match the topic you need to document to a suggested file:

| If the topic is... | The suggested file is |
|---|---|
| Billing, subscriptions, ARR (annual recurring revenue) or transactions | `revenue.md` |
| Accounts, authentication or user attributes | `users.md` |
| Feature usage, events or sessions | `product.md` |
| DAU/WAU/MAU (daily, weekly and monthly active users), retention or activation | `growth.md` |
| CRM (customer relationship management), pipeline or opportunities | `sales.md` |
| Campaigns, attribution or leads | `marketing.md` |
| Tickets, CSAT (customer satisfaction) or response times | `support.md` |

A few neighbouring topics fall in different files under this split. Leads are listed with marketing, while opportunities and pipeline are listed with sales. Account records and user attributes go with users, but counts of active users, retention and activation go with growth. Events and sessions belong to product. Subscriptions and transactions are grouped under revenue, not under sales.